A site reliability engineer attending a workshop finds his Minecraft setup failing in some unclear way. Out of habit he wants to see the state of every component before restarting anything.

The `/cwc-fix` command for Agent Battle, Anthropic's Managed Agents workshop in the anthropics/cwc-workshops repository, works in that order. It tells Claude to run the whole health check first and then reason from the results. The check covers five areas: running processes, local bot state, relay registration, the event server's leaderboard endpoint, and recent errors in the logs. Three of them look like this:

```bash
ps -eo pid,comm,args | grep -E 'java.*server.jar|node.*bot.js|node.*server.mjs|cloudflared' | grep -v grep
curl -fsS -m 3 http://localhost:8088/state 2>&1 | head -c 400 || echo "(unreachable)"
tail -20 /tmp/mc-server.log /tmp/mc-bot.log /tmp/event-local.log 2>/dev/null
```

The process line looks for `java` running `server.jar`, `node` running `bot.js` or `server.mjs`, and `cloudflared`. The results point to a branch of the command's decision tree.